**`Last-Event-ID` and SSE event IDs (removed)**

The `Last-Event-ID` header and SSE event IDs provided stream resumability and message redelivery on the Streamable HTTP transport of the Model Context Protocol (MCP). Specification revision 2026-07-28 removed them from that transport under SEP-2575. In that revision, a response stream that breaks loses the in-flight request. A client that wants to retry sends a new request and gives it a new request ID.